Prompt engineering precedes latency work in the recommended sequence for a Claude application. The first goal is a prompt that works well with no model or prompt constraints. Only after that should a developer try strategies such as a faster model, fewer prompt and output tokens, or streaming. Reversing the order carries a risk: reducing latency prematurely might prevent the discovery of what top performance looks like.